If an edit from the Claude sidebar turns out wrong, Undo reverses the most recent change, and restoring a prior version from File, Version history goes further back. When browsing that history, look for the user's own name, because Google records Claude's in-place changes to a document, spreadsheet, or deck as that person's edits. This is how editing works in the beta extension Claude for Google Workspace.